**Q: We've rolled out a few plugins and I'd love to see who's installing and using each one day to day. What does Claude's Analytics API give me, and can I split it by person or team?**

The Claude organization Analytics API reports this in the `AnalyticsPluginActivity` object, which holds install and invocation activity for one plugin on a given day. You can split it with the `group_by[]` parameter:

- `group_by[]=user_id` makes each row one (plugin, user) cut.
- `group_by[]=rbac_group_id` makes each row one (plugin, group) cut.
- `group_by[]=product` makes each row one (plugin, product) cut.

The flat `user_id`, `rbac_group_id` or `product` key on the row identifies the cut, and the counts in that row are scoped to it.